**Q: Am I right that when someone leaves a Zoom Video SDK session, my app should detach their video itself?**

Yes. In the partner-built Zoom plugin for Claude (anthropics/knowledge-work-plugins), the Video SDK skill lists `user-added` and `user-removed` among the required events, covering participants who join and leave. When `user-removed` fires, the handler calls `stream.detachVideo(payload.userId)` on the session's media stream, `stream`. The joining side has its own job: on `user-added`, the app checks `bVideoOn`. The skill sketches both handlers on the SDK client like this:

```javascript
client.on('user-added', (payload) => { /* check bVideoOn */ });
client.on('user-removed', (payload) => { stream.detachVideo(payload.userId); });
```